Hackathon rules give a student team one Google Cloud project and a weekend to build a campus lost-and-found assistant. They want a first reply from Claude in Python before designing anything else.

After `pip install -U "anthropic[vertex]"`, this script calls Claude Opus 5.6 on Claude Models on Google Cloud (Google managed):

```python
from anthropic import AnthropicVertex

client = AnthropicVertex(project_id="MY_PROJECT_ID", region="global")

message = client.messages.create(
    model="claude-opus-5-6",
    max_tokens=1024,
    messages=[{"role": "user", "content": "Hey Claude!"}],
)
print(message)
```

They replace `MY_PROJECT_ID` with their own project ID, and `region="global"` selects the global endpoint. The client authenticates with Application Default Credentials, which might require running `gcloud auth application-default login`. Claude Opus 5.6 also needs a project with data sharing turned on or zero data retention approved for that model, and without either one the request returns a 403 error.